Coverage under Access Transparency starts when the feature is enabled for your Claude Platform organization or workspace, and up to 2 hours might pass before your content is covered. The feature logs human views by Anthropic personnel as `anthropic_access` events in the Compliance API. Older content that is still inside your retention window at enablement might generate events when accessed, but Anthropic gives no guarantee for anything written before enablement. Use the enablement date as the point where reliable coverage begins.